Claude Mythos Preview, Claude Opus 4.6, and Claude Sonnet 4.6 each support extended thinking, adaptive thinking, and effort on Claude Platform. Extended thinking is the `"enabled"` thinking type with a fixed `budget_tokens` budget. On Claude Opus 4.6 and Claude Sonnet 4.6, that support is marked deprecated. Requests to these models that set `budget_tokens` can move to adaptive thinking and effort, since both are available.